"AI Policy Monitor — Sweep Report" is the title of the sweep output template in the ai-governance-legal plugin's policy-monitor skill (anthropics/claude-for-legal). Its opening lines give the date, the files scanned, the files new since the last sweep, and the gap counts:

```markdown
**Date:** [date]
**Outputs scanned:** [N files] | **New since last sweep:** [N files]
**Gaps found:** [N] REQUIRED | [N] ADVISABLE
```

The headings that follow are REQUIRED updates, ADVISABLE updates, No action needed, Use case registry sync (suggested entries for approved use cases not yet in the registry) and Next steps.